**WIF tokens and the MCP tunnel setup component**

WIF tokens, issued through Workload Identity Federation, are the credentials the setup component relies on when you deploy MCP tunnels on Claude Platform (research preview) with Docker Compose and programmatic access. Their lifetime is short: 1 hour by default. Each one expires on its own, so once the setup component has finished fetching the tunnel token and registering the CA with Anthropic, no WIF token needs to be revoked.